**I'm writing a type for the response I get after creating an org webhook endpoint on the Claude API. What fields should it have?**

`POST /v1/organizations/webhooks` returns a `BetaNewOrganizationWebhookEndpoint` object with ten fields: `id`, `created_at`, `updated_at`, `name`, `description`, `disabled_reason`, `enabled_events`, `signing_secret`, `state` and `url`.

`created_at` and `updated_at` are date-time strings in RFC 3339 format, such as `2019-12-27T18:11:19.117Z`, marking when the endpoint was created and last changed. `enabled_events` is an array of event types, `state` is `"enabled"` or `"disabled"`, and the rest are strings. Store `signing_secret` right away, because no read returns it. The operation is in beta (`anthropic-beta: webhooks-2026-10-07`), is turned on per organization by Anthropic, and is unavailable with HIPAA readiness enabled.